Niteshift supports linked billing, which is in beta. The arrangement has a condition: Anthropic must bill the customer's Claude Platform organization directly. If it does, the customer can link that organization in Niteshift, and Anthropic then bills the customer for the Claude usage that takes place in Niteshift, a cloud agent platform powered by Claude.